A first-year analyst at a boutique advisory firm is asked at six in the evening for a single slide summarizing a target company, to go into tomorrow's pitch book. The Investment Banking plugin in Anthropic's GitHub repository anthropics/financial-services has a command for this job: `/one-pager [company]`. It creates a professional one-page company strip profile, a compact single-slide summary of a business, for pitch books and deal materials, using a branded PowerPoint template.

The analyst loads the plugin and runs the command:

```bash
claude --plugin-dir /path/to/investment-banking
```

```
/one-pager [company]
```

The argument can be a company name or a ticker. When one is supplied, the command uses it. When the analyst types the command with nothing after it, Claude asks, "What company would you like to profile?"